Anthropic's text watermark is carried by text that supported Claude models generate, and it holds no information about the developer who sent the request. It also holds no information about that developer's organization. The watermark marks the output as AI-generated content, while details of the person or the company calling the Claude API are not part of it.